# Design note: rollout and rollback for Claude Opus 5.6 on the Claude API

**Context.** A service runs high-volume, multi-turn conversations on Claude Opus 4.8 through the Messages API, and its organization holds a Priority Tier commitment. The service is moving to `claude-opus-5-6`.

**Capacity.** Priority Tier isn't supported on Claude Opus 5.6, so capacity for the new model is planned apart from the commitment. On the Claude API, Claude Opus 5.6 draws on the same rate limits as Claude Opus 5.5, custom limits included. It also has a ramp limit of its own, and for that reason heavy traffic moves over in stages.

**Effort.** Effort is a request setting with levels such as `medium` and `high`. Claude Opus 4.8 defaults to `high` and Claude Opus 5.6 defaults to `medium`, so a request that leaves the field out would run a level lower after the switch. The rollout pins the current level:

```json
{
  "model": "claude-opus-5-6",
  "max_tokens": 4096,
  "output_config": { "effort": "high" },
  "messages": [{ "role": "user", "content": "..." }]
}
```

Trying several levels is a valid alternative and is scheduled as follow-up work.

**Conversations that cross models.** The client sends the entire history whichever model handles the next turn. The API drops the thinking blocks, which hold a model's reasoning, that the receiving model can't read, and it charges nothing for them.

**Rollback.** A conversation that rolls back to Claude Opus 4.8 continues without the reasoning that Claude Opus 5.6 produced, because that reasoning transfers to no other model. A refusal fallback, which retries a declined request on another model, has the same effect. Stored histories keep those blocks, since Claude Opus 5.6 can read them again when the conversation is routed back to it.